# How to take inventory of a session's threads (Claude Managed Agents, Python SDK)

A multiagent session in Claude Managed Agents (beta, header `managed-agents-2026-04-01`) runs each agent in its own session thread. These steps show which threads exist and how many count toward the thread limit.

**1. List the threads.** With `client` as your Python SDK client and `session` as an existing session:

```python
for thread in client.beta.sessions.threads.list(session.id):
    agent = thread.agent
    label = agent.type if agent.type == "advisor" else agent.name
    print(f"[{label}] {thread.status}")
```

Advisor threads are labeled by the agent's `type`, and all others by the agent's `name`.

**2. Find the primary thread.** The full list contains it. Its `parent_thread_id` is `None` in Python, which corresponds to `null` in the API and `""` in Go. All remaining entries are child threads.

**3. Identify workflow threads.** The `workflow_run_id` field has a value only on threads that belong to a workflow run. Elsewhere it is `null` (`None` in Python).

**4. Narrow by status if needed.** The list request accepts a `statuses[]` parameter, given once per status:

```
?statuses[]=running&statuses[]=idle
```

A request without the parameter returns threads in every status.

**5. Compare against the limit.** A session holds no more than 25 child threads at once. Leave the primary thread out of the count, along with advisor consultation threads and workflow run threads, which are exempt. Idle threads keep their place until you archive them, so a list filtered to `running` alone can understate usage. A session with 5 running and 20 idle, unarchived subagent threads is already at the limit.